# Questions and Answers: reg-feed-watcher for a Commercial or Regulatory Team

These answers come from the Regulatory Source Catalog of the reg-feed-watcher skill in Anthropic's claude-for-legal regulatory-legal plugin. Its URLs were verified as of May 2026.

**What does the catalog suggest that a broad in-house team watch first?**
Its starter pack for a commercial or regulatory team lists the Federal Register (all agencies of interest), SEC RSS, CFPB, DOJ Antitrust, DOJ Main, FCC, DOL, a BIS page watch, OFAC email, the European Commission Press Corner and the FCA. IAPP and Lexology are added for aggregator coverage.

**Why is OFAC followed by email?**
RSS for OFAC Recent Actions, at `https://ofac.treasury.gov/recent-actions`, was retired in January 2025. Email is the supported channel.

**Has another listed body dropped RSS?**
ENISA has discontinued its feeds, and its replacement subscription mechanism is pending.

**Why does BIS need a page watch?**
The Commerce Department bureau's news page, `https://www.bis.gov/news-updates`, is HTML only. For BIS rule-level events, the catalog says to use the Federal Register API.

**Can HHS OCR be followed separately?**
No OCR-specific feed exists. OCR is included in the HHS-wide RSS.

**How is a feed found for an agency that the catalog omits?**
Start by trying `/rss`, `/feed` or `/news.rss` on the agency's site, or view the page source and look for `<link rel="alternate" type="application/rss+xml">`. A candidate URL must then be validated, in a browser or with `curl`, to confirm that it returns XML or JSON.